The incident brief template in the `/brief` skill of Anthropic's legal plugin has nine sections. In order, they are Situation Summary, Timeline, Immediate Legal Considerations, Relevant Agreements, Internal Response, Key Contacts, Recommended Immediate Actions, Information Gaps, and Sources Checked. The template is used when a user runs `/brief incident [topic]` to get a rapid briefing on a developing situation that needs immediate legal attention.